Compiling JSON output schemas takes time, and on Claude Opus 5.6 and Claude Sonnet 5.6 that time is rationed per organization. Once the organization's share is spent, requests are rejected even if the per-minute request and token limits have not been exceeded. Callers on Amazon Bedrock and Vertex AI see status 529, and callers on the Claude API see status 429. The error code for the condition is `schema_compilation_rate_limit_exceeded`.